A pub-quiz app in TypeScript hits an API error just after a player submits an answer. The app shows a brief apology and moves on, and from then on the conversation has no trace of that answer.

The app uses the SDK thread helper for message threads, the beta Messages API feature (header `message-threads-2026-08-12`) that keeps a conversation on the server so each turn sends only new messages. A call to the helper can fail before a response starts, for example with an API error. When it does, the helper drops the messages given to that call.

The fix is to hold on to the player's answer until the call succeeds and, after such a failure, pass it to `send()` again. A stream that ends partway through a response is a different case: there the helper keeps what arrived, and `send()` with no messages resends the interrupted turn.